**Our org pushes a proxy and a custom CA through the admin console, but they don't seem active right when Claude Code starts. Bug?**

No, this is deliberate. Claude Code caches server-managed settings (the configuration Team and Enterprise Owners set in the claude.ai console), but it holds back proxy and TLS variables in the cached `env` block until the server confirms the payload for that session. The withheld group includes `HTTPS_PROXY`, `NODE_EXTRA_CA_CERTS`, and the mTLS client certificate variables `CLAUDE_CODE_CLIENT_CERT` and `CLAUDE_CODE_CLIENT_KEY`. The point is to stop a cached proxy or certificate authority from redirecting or intercepting the very fetch that confirms the settings. Until a fetch succeeds, the values remain withheld. Endpoint-managed settings, deployed through MDM or `managed-settings.json`, aren't subject to this hardening.